Uploading a spreadsheet that several Claude API calls will draw on is one task, and creating a custom agent skill is another. Each goes to a separate path, and both paths accept `POST` and `GET`:

```
POST /v1/files     GET /v1/files
POST /v1/skills    GET /v1/skills
```

Files meant for use across multiple calls are uploaded and managed on the first line's path, which is the Files API. Custom agent skills are created and managed on the second line's path, which is the Skills API.